**Which event fits which stage of a tool call**

Preventing a tool from running in Claude Code requires a hook that fires ahead of execution, and that event is `PreToolUse`. Follow-up work after a successful call, such as formatting an edited file, belongs to `PostToolUse`. A failed call triggers a separate event, `PostToolUseFailure`. When Claude issues several tool calls in parallel and you want to act once all of them have resolved, before the model is called again, use `PostToolBatch`.